School-bus dispatchers in a rural district type route changes into a Java program, then rewrite each change by hand as a notice for parents. The district's programmer would like Claude Opus 5.6 to draft those notices from inside the same program.

The Anthropic Java SDK is on Maven Central and is added with this dependency line:

```kotlin
implementation("com.anthropic:anthropic-java:3.27.0")
```

Requests are assembled with a builder: chained calls set the model, the token limit and the user message, and `.build()` finishes the object. The client comes from `AnthropicOkHttpClient.fromEnv()`, the finished parameters go to `client.messages().create(...)`, and the reply is read through the method `message.content()`.

```java
import com.anthropic.client.okhttp.AnthropicOkHttpClient;
import com.anthropic.models.messages.MessageCreateParams;
import com.anthropic.models.messages.Model;

static void main() {
    var client = AnthropicOkHttpClient.fromEnv();
    var message = client.messages().create(MessageCreateParams.builder()
        .model(Model.CLAUDE_OPUS_5_6)
        .maxTokens(1024)
        .addUserMessage("Write a parent notice: Route 12 runs 20 minutes late.")
        .build());
    IO.println(message.content());
}
```